# On-call runbook: "plugin scan blocked" alert

This runbook covers alerts raised when a plugin version in the Claude Platform Plugins API has a content scan result other than `pass` or `warn`. The served version is the one that members receive, and a plugin becomes pinned, permanently, once its served version is chosen with `served_version_id`.

**1. Read the version again.** The alert may be stale. If the scan result now differs from the one in the alert, follow the newer result.

**2. Find out whether members have lost the plugin.** If they have, and the plugin is organization-owned and in a `manual` marketplace, you can restore it before fixing anything. Point `served_version_id` at an earlier version whose scan does not withhold the plugin. Tell the plugin's maintainers, because the pin cannot be undone: their fix will not reach members until someone sets `served_version_id` to it, after its scan reads `pass` or `warn`.

**3. Identify the release pipeline stage.**

*Still in setup.* An unpinned plugin can be lost by members after an upload, so do not upload casually. Check again by repeating the step **Check the scan of the version you want served**. While the scan is `processing`, moving to another version is allowed, but uploading the same files is not the way to do it.

*A new build.* The plugin is pinned and members keep the served version in the meantime. Leave the build's version ID on record. A later run skips the upload and begins at **Check the new version's scan** with that ID. Developers can keep uploading later builds, and any upload is made as the next build.

**4. Close the alert.** For a blocked new build, stop checking it once a later build has been promoted.